**Scheduled tasks and local folders in Claude Cowork**

A scheduled task in Claude Cowork runs at a set time, such as every weekday at 9am, and it can use a folder on your computer under one condition. The computer must be on and awake with the Claude desktop app open, so that Claude can access the folder. A task that writes incident review drafts to a local `Support/Incidents` folder falls under this requirement.